`zoomSdk.getRunningContext()` belongs to the Context APIs of the Zoom Apps SDK (`@zoom/appssdk`). It takes no arguments and returns an object with a `context` field, a string that names the running context. Its values include `'inMeeting'`, `'inMainClient'`, `'inWebinar'` and `'inImmersive'`. Those four are not presented as the complete set, since the listed values end with an ellipsis.

```javascript
const { context } = await zoomSdk.getRunningContext();
// 'inMeeting' | 'inMainClient' | 'inWebinar' | 'inImmersive' | ...
```